# Questions and answers about the Anthropic Foundry SDK for TypeScript

**Where is the code for the Foundry SDK?**
It is in `packages/foundry-sdk`, a directory of the repository `anthropics/anthropic-sdk-typescript`.

**When did the package first appear?**
The Foundry SDK was added on 2025-11-18, and the version that added it was 0.2.0.

**Did any release change how streamed tool input is handled?**
Yes. Partial tool JSON input is the incomplete JSON input of a tool call during streaming. On 2026-06-18, version 0.4.0 switched the SDK to parsing it lazily. A developer who compares streaming behavior across Foundry SDK versions should treat 0.4.0 as the dividing line for that change.

**Was the move to 1.0.0 a breaking one?**
It was flagged that way. Version 1.0.0 came out on 2026-10-21 and added support for the new API version `2026-10-21`, which the release notes listed both as a feature and as a breaking change. The API version carries the same date as the SDK release.

**What followed 1.0.0?**
One day later, on 2026-10-22, version 1.1.0 brought API support for message threads. Version 1.2.0 was released on 2026-12-09.

**Can a script import `package.json` from the Foundry SDK package?**
Support for importing `package.json` from each package was the feature that version 1.2.0 added. A project on 1.1.0 or earlier predates that support and needs an upgrade to 1.2.0 to get it.